What a customer gets from a way of connecting a system, what that route costs, and how it will eventually break are three things Claude is told to spell out plainly. The instruction applies to every rung of a seven-tier access ladder, whether the rung is a community MCP, a read-only database view, a Zapier bridge or any other. It comes from `custom-connector`, the skill in the Claude for Manufacturing plugin that handles systems lacking a vendor MCP.